**The MAINTENANCE NOTES template**

MAINTENANCE NOTES is an HTML comment template for Claude Code slash commands, shown in the command-development skill of the plugin-dev plugin. It has seven parts: CODE STRUCTURE, DEPENDENCIES, PERFORMANCE, SECURITY CONSIDERATIONS, TESTING, FUTURE IMPROVEMENTS and RELATED FILES. CODE STRUCTURE maps line ranges to their purpose, and FUTURE IMPROVEMENTS lists TODO items. A shortened excerpt of the sample:

```markdown
<!--
MAINTENANCE NOTES:

CODE STRUCTURE:
  - Lines 1-50: Argument parsing and validation
  - Lines 51-100: Main processing logic

FUTURE IMPROVEMENTS:
  - TODO: Add support for TOML format
-->
```